**Speed-to-lead forbids invented familiarity**

The speed-to-lead skill in Anthropic's Small Business plugin tells Claude not to invent familiarity with a prospect, for example by claiming to have followed their company. Replies should reference only what the prospect actually wrote in the inquiry. According to the skill's gotchas file, praising a prospect's work when nobody looked is the same tell as a template. The file adds that it is worse in an instant reply, because the timing makes it obvious that nobody could have looked.